**Q: What did early Claude Code offer for figuring out why an MCP server was failing?**

Claude Code 0.2.31 added an MCP debug mode. Users ran Claude Code with the `--mcp-debug` flag to get more information about MCP server errors. The flag shipped in the same release as custom slash commands, which came from Markdown files in `.claude/commands/` directories.

It came well before the `--debug` mode, which Claude Code introduced in version 0.2.117. For startup timing, version 0.2.41 added the `MCP_TIMEOUT` environment variable to configure the MCP server startup timeout.